Vibe.co is a self-serve streaming TV advertising platform with 500+ premium channels. It has a listing on the Claude marketplace at claude.com/marketplace/plugins/vibe-co, where its tagline reads "Plan, launch and measure TV ads wherever you use Claude." The listing carries an "Add to Claude" button, and once Vibe.co is connected, an advertiser can work on streaming TV campaigns by talking with Claude.